**Every screenshot I send has identical data. What did I miss?**

Newcomer, Python. I copied this sample for Claude's computer use tool (`computer_toolset_20260801`):

```python
PLACEHOLDER_PNG = "iVBORw0KGgoAAAANSUhEUgAAAAEAAAABCAYAAAAfFcSJAAAADUlEQVR42mNkYPhfDwAChwGA60e6kgAAAABJRU5ErkJggg=="


def capture_screenshot() -> list[ImageBlockParam]:
    return [
        {
            "type": "image",
            "source": {
                "type": "base64",
                "media_type": "image/png",
                "data": PLACEHOLDER_PNG,
            },
        }
    ]
```

**Answer:** That function never looks at your screen. `PLACEHOLDER_PNG` is stand-in data; a real executor captures the display and returns that PNG. Keep the structure, which is a list holding one `image` block with a base64 `image/png` source, and put your base64-encoded capture in `data`. Size it first: the Claude API doesn't downscale these images and rejects an oversized `tool_result` image with a validation error.